Rather than design it from a blank page, a developer at a furniture-restoration marketplace wants a reference to study. Her goal is to stop code in the agent's container from using the route to Claude as a way to ship data elsewhere.

Anthropic provides one for self-hosted Claude Managed Agents (beta): the NVIDIA OpenShell sandbox example, found in the `anthropics/claude-quickstarts` repository at `managed-agents/self-hosted-sandboxes/openshell`. It uses a spawn script, the kind that the `ant` CLI poller calls for each work item to launch a sandbox.

The problem it addresses is that sandbox code can call `api.anthropic.com` with its own Developer API key and then reach other servers through features such as the MCP connector. The remedy is a proxy outside each sandbox that forwards only that session's API calls, with all other routes to the API blocked.